**Permission policies on custom tools in Claude Managed Agents**

Permission policies govern whether a call to a custom tool in Claude Managed Agents is allowed. They were added to custom tools on December 9, 2026. With `auto`, the server checks each call. With `always_ask`, you approve each call yourself. Whichever of the two you pick, your application has a duty of its own: it must run only the custom tool calls that are allowed.